Unified Claude in Claude Desktop on Linux (beta) treats virtualization as optional. The reason is that with unified Claude, tasks run in the cloud, so virtualization isn't mandatory for getting started. It is needed for one purpose only: letting Claude run commands on your own computer. A Linux user who doesn't want Claude running local commands can leave virtualization unconfigured.